# Timeline: one matter from intake to archive

This sequence follows a matter (one client engagement) with the slug `zenith-renewal` through the matter-workspace skill of the employment-legal plugin, part of Anthropic's claude-for-legal repository. It assumes matter workspaces are enabled.

**Opening.** Once the intake for the new matter is done, the folder `matters/zenith-renewal/` holds `matter.md`, an empty `notes.md` and `history.md`. The history file is append-only, with the newest entry on top. Its first entry is a dated "Matter opened" note stating that intake is completed, giving the slug and the active status, and adding any starting context that is worth keeping beyond `matter.md`.

**Switching in.** A new matter does not become active automatically, so the practitioner runs:

```
/employment-legal:matter-workspace switch zenith-renewal
```

Claude's instructions are to verify `matters/zenith-renewal/matter.md`, set the line in the practice-level CLAUDE.md to `Active matter: zenith-renewal`, and display the matter.md summary for confirmation. Had the file been missing, Claude would offer `/employment-legal:matter-workspace new <slug>` instead.

**Checking the roster.** Running `/employment-legal:matter-workspace list` has Claude go through `matters/*/matter.md`, pull each status from the front-matter or first few lines, and print this table, with `*` on the active matter:

| Slug | Client | Matter type | Status | Opened | Active |
|---|---|---|---|---|---|

**After closing.** When the matter is closed, its folder moves to `matters/_archived/zenith-renewal/`, and `list` shows it under a separate "Archived" heading. Nothing is deleted: the skill archives closed matters, does not enforce retention, and leaves retention policy outside its scope.